"We only have 40,000 scans, so one upload should do it," says a developer at a genealogy service that wants Claude to transcribe photographed family letters in bulk.

The count is only half of the check. Claude's Message Batches API, which runs Messages API requests asynchronously at half the standard price, caps each batch at 100,000 requests or 256 MB. Forty thousand requests is comfortably below the first ceiling, but the job must also fit the second. If the 40,000 requests together exceed 256 MB, they have to be divided across several batches.

The developer therefore tracks two numbers while assembling a batch: how many requests it holds and how large it has grown. A new batch is started before either limit is passed, and each one is submitted to `POST /v1/messages/batches`, or through `client.messages.batches.create` in the Python SDK.